**How Claude spread through Montgomery County Food Bank: a sequence**

The Claude customer case study on Montgomery County Food Bank in Texas traces adoption from one employee to several teams.

**An early adopter.** Jay Martin, the food bank's Marketing and Communications Manager, was an early adopter of Claude.

**The arrival of Claude Opus 4.** When that model came out, Martin saw capability climbing quickly and told Scott Burns, the President and CEO.

**A nonprofit license.** The food bank then signed up. “It felt like having a coworker I could explain the mission of the food bank to and not have to re-explain,” Martin said.

**Seats and setup.** At the time of the case study, about 14 staff held paid seats. Martin reserved them for people who would use tools such as Claude Cowork in depth, and he showed each team how to build a Claude project that holds its own documents.

**A rule for picking a model.** Staff who don't know the answer to what they're asking were told by Martin to use Claude Opus 5.5. Those who already know how the result should look, and who want Claude to be the workhorse, were pointed to Claude Sonnet 5.5.

**Daily use.** Martin turned to Claude in Chrome every day for form building and website editing. The Programs, Sourcing and Operations teams worked with Claude inside the food bank's Microsoft apps to build slide decks, dashboards and one-pagers.

**Martin's assessment.** “If you want your team of five to feel like a team of 15, use Claude. It allows more focused and precise work.”